**Where an agent's search results are localized**

Localizing web search results relies on an approximate location for the user, described by four strings. An IANA identifier such as "America/Los_Angeles" goes in `timezone`. An uppercase ISO 3166-1 code of two letters goes in `country`. The name of a region or state is held in `region`, and the name of a city in `city`. For agents read with the `anthropic_beta_agents` data source of the Anthropic Terraform provider, these read-only values are grouped in the `user_location` block:

```
items.tools.agent_toolset_20260401.configs.web_search.user_location
```